Reporters at a regional newsroom use a headline-suggestion tool whose main Python client authenticates to the Claude API with a profile. For an archive job, the developer wants a derived client that uses a plain API key, and wonders whether the profile must be cleared first and what happens to its base URL.

With the `anthropic` SDK v2 (API version `2026-10-21`), a credential given to `copy()` or `with_options()` replaces the client's own, whichever kind either one is:

```python
archive_client = client.with_options(api_key=key)
```

A base URL and headers that came from the old credential's config or profile leave with it, and the new credential's are used. A base URL that the developer passed explicitly stays. Only one credential may go into a single call, since two or more raise `ValueError`.